"Video Editor AI Megascenes" is one of the items included in Video Editor AI, a plugin in the Claude marketplace. According to the plugin's listing, this item connects to megascenes.com. The plugin as a whole is described as a clip editing studio that edits a video from the user's MegaScenes library and saves it as a finished MP4.